Dana, a marketing operations specialist, wants to know exactly where her team's saved brand rules must sit for Claude to find them. She assumes that a short file path is resolved from wherever the agent happens to be running.

The `/brand-voice:enforce-voice` command in Tribe AI's Brand Voice plugin rules out that approach. It tells Claude to check for this file inside the user's working folder:

```
.claude/brand-voice-guidelines.md
```

It also says: "Do NOT use a relative path from the agent's current working directory." The reason given is that in Claude Cowork the agent runs from a plugin cache directory, so a path relative to that directory would not lead to the user's folder. For Dana, the location that counts is the working folder selected for the session. If none is set, the file check is skipped.